**Q: Prospect's statement has no date and one balance is unreadable. What goes in the Claude for Financial Advisors intake summary?**

The marker "— not shown on file provided" goes in both places. The prospect summary template in the prospect-intake skill of Anthropic's Claude for Financial Advisors plugin uses that text whenever the supplied file lacks a custodian or provider, a statement date or an account's holdings, so it fills the statement date cell here. The unreadable balance affects the "Total across all accounts" line. If any account's value couldn't be read, the same marker takes the place of the dollar total. With three accounts and only two readable values, for example, that line carries the marker instead of a sum of the two.